**Changing the workflow size in Claude Code, and why the `/config` row can vanish**

*I went to change the Dynamic workflow size in `/config` and the row is gone. How else do I set it?*

A missing row means a settings file supplies `workflowSizeGuideline`. A value in a settings file outranks `/config`, and Claude Code hides the row while one exists, so edit it in that file.

The size guideline, which advises Claude on how many agents a dynamic workflow should use, can be set three ways: pick a value for Dynamic workflow size in `/config`, put the `workflowSizeGuideline` key in any settings file, or run a command such as:

```
/config workflowSizeGuideline=small
```

The change applies starting with your next prompt.